**Q: I see `ccr_agent_proxy_provisioning_link_submitted` in the Compliance API feed. That means the credential is live now, right?**

No. That activity in `GET /v1/compliance/activities` means a teammate submitted a credential through an agent proxy provisioning link, the one-time link an organization owner generates for someone without the owner role. Submission creates two things: the credential, which holds the secret that the Claude Code agent proxy injects into requests to approved external services, and a rule in a disabled state. The credential takes traffic only after an organization owner enables it.

Expect a second activity for the same submission. The submitted event records the link-mediated lifecycle, and the credential itself additionally emits `ccr_agent_proxy_credential_created`, so seeing both does not mean that two credentials were made.